**"Learn to work agentically"**

"Learn to work agentically" is a part of the Claude Academy course AI Fluency for Scientists (beta). It notes that in a chat you direct every step, so the AI saves you time only while you are there. It teaches how to hand over a whole workflow and how to know whether the result can be trusted. Learners finish with a tested skill that does part of their work the way they would, and an agent that reports on their field every week.